A token with 25 seconds of life left is too close to expiry to put in an agent's sandbox. Under Linked billing, a feature of the Claude Platform OAuth beta that gives each customer an access token able to bill only them, whatever gets written must be over 30 seconds away from its expiry time, `expires_at`. The writing is done by code in the sandbox that runs as the agent's user. That code gets each refreshed token from the developer's back end, and building the channel between the two is the developer's job.